An employee who expected their company account but sees a personal one on Anthropic's learning site probably authorized while the personal account was active. Claude Academy records learning under the account and organization active at that moment. Company-attributed learning starts after signing out of claude.ai, returning through the company's SSO, and authorizing Claude Academy again. This applies going forward only: re-authorizing leaves earlier enrollments and progress on the personal account.